While a founder is off collecting an API key and any connector token or webhook, the launch preparation does not wait. The approved design brief named those credentials and where to find them, so the fetching runs alongside three jobs that work without the key: payload validation, the writing of `LAUNCH.md` with a launch sequence that can be resumed, and the `ant`/curl check. In Anthropic's launch-your-agent skill for Claude Managed Agents, this is the Stage step.